An accountant's son is writing a bookkeeping tool for the family firm, and one table will hold sums of money taken from Claude API beta objects. He is unsure whether to plan for euros, pounds and other currencies in that table.

Two types in the Claude API's Beta reference settle the matter. `BetaMonetaryAmount` is an object described as "A monetary amount in a specific currency." `BetaCurrency`, the reference's currency type, has exactly one value:

```
BetaCurrency = "USD"
```

No other currency code is defined for `BetaCurrency`. He can therefore model that type in his tool as the single string `"USD"`, with no list of alternatives to choose from, and he treats each `BetaMonetaryAmount` as a sum that belongs to a specific currency.